**Q: Claude sometimes refuses a request in my app. Do I have to wrap every call in retry logic to try another model?**

No. Claude's SDKs offer client-side fallback, a beta feature for the Messages API that takes care of this. It's built as SDK middleware, meaning code that runs around each request the client sends. You give the middleware a list of models, and when a request is refused, it retries that request on the next model in your list. The setup happens once, on the client object, so the individual call sites don't change. Your users get an answer from a fallback model while your application contains no retry code of its own.